**Why does a streamed text block from Claude start out blank?**

*I grabbed `content_block.text` from the start event, expecting the first words, and got an empty string.*

In a Messages API stream, `content_block_start` announces the block, and a text block opens with `"text": ""`. The words come afterward as `text_delta` fragments. A reply of "Hello!" can look like this:

```sse
event: content_block_start
data: {"type": "content_block_start", "index": 0, "content_block": {"type": "text", "text": ""}}

event: content_block_delta
data: {"type": "content_block_delta", "index": 0, "delta": {"type": "text_delta", "text": "Hello"}}

event: content_block_delta
data: {"type": "content_block_delta", "index": 0, "delta": {"type": "text_delta", "text": "!"}}

event: content_block_stop
data: {"type": "content_block_stop", "index": 0}
```

Append each `delta.text` to the block at that `index`. Here `"Hello"` and `"!"` build up block 0, and `content_block_stop` marks it finished.